`bootstrap_expires_at` is a field in the response of a bootstrap endpoint, the organization-hosted HTTPS handler that gives the Claude for Office add-in its per-user config. It holds an epoch timestamp that marks when the config goes stale. The value may be in seconds or in milliseconds, and the unit is auto-detected. The add-in re-fetches the config before that time arrives. When the field is omitted, the config lives until the Office taskpane reloads.